Margaret keeps the books for a family bakery and automates her reports with scripts. She set up a warning in Claude Code for package installs, then watched an install run with no message at all.

When a rule from the hookify plugin (in Anthropic's claude-plugins-official repository) doesn't trigger after creation, the `/hookify` command file gives these checks:

1. Verify the file is in the project's `.claude/` folder and not the plugin's `.claude/`.
2. Check the file with the Read tool to ensure the pattern is correct.
3. Test the pattern with `python3 -c "import re; print(re.search(r'pattern', 'test text'))"`.
4. Verify that `enabled: true` is in the frontmatter, the YAML block at the top of the rule file.

The file adds a reminder that rules work immediately and need no restart, so reopening Claude Code is not part of Margaret's fix.